Omar runs a Model Context Protocol (MCP) server that generates small chart images for a sales team. He has postponed sending those images back to the client because he assumed that a new file-transfer standard had to be finished first.

No waiting is needed. Server-to-client delivery of small files is already covered by MCP Resources and `BlobResourceContents`, and for that reason the MCP File Uploads Working Group places it out of scope. Omar should use those existing mechanisms for his charts. The working group's download work, a secondary goal, applies only to different cases: a tool returning a file that is too large for a JSON-RPC message, or a file that needs authorization to fetch. A small chart that is freely returned in a response falls into neither case.